`deferred` is a value of `tool.accept_decision` on the Claude for M365 add-in's `agent.tool_execution` span, sent to a custom OpenTelemetry collector. It means that no approval was required when the tool started and that the tool is one of six the add-in does not hold for approval before they start: `execute_office_js`, which runs a script Claude wrote, `store_blob`, and Outlook's `present_draft_email`, `present_draft_event`, `set_appointment_recurrence` and `update_writing_style`. These tools are usually `deferred` in "Ask before edits" and "Accept all edits" mode and usually `auto_accept` in "Skip all permissions" mode. Some can still ask for approval during the run.